A keyword list sits in front of a knitting pattern helper. Messages containing "resize" or "gauge" get a long "reason carefully" prompt, and everything else gets a short one. The list keeps guessing wrong, and the Go developer is tired of extending it.

Adaptive thinking on the Claude API takes over that decision. It is the recommended mode for Claude 4.6+ models, and with it Claude decides dynamically when to think and how much. In the Anthropic Go SDK one request shape then serves every message:

```go
adaptive := anthropic.ThinkingConfigAdaptiveParam{}
params := anthropic.MessageNewParams{
    Model:     "claude-opus-5-6",
    MaxTokens: 16000,
    Thinking:  anthropic.ThinkingConfigParamUnion{OfAdaptive: &adaptive},
    Messages: []anthropic.MessageParam{
        anthropic.NewUserMessage(anthropic.NewTextBlock("Resize this hat pattern for a toddler.")),
    },
}
```

The developer still has a lever: the `effort` parameter, combined with adaptive thinking, trades cost against quality. On Claude Opus 5.6 it is `Effort` under `OutputConfig` and defaults to `medium`.